**Claude Fable 5.2 release date? And does it get shut off in November 2027?**

Claude Fable 5.2 (`claude-fable-5-2`) was released on November 9, 2026, with the status Active (latest). The November 2027 date that you've seen is a floor, not a scheduled shutdown. Anthropic lists the model's retirement as "not sooner than November 9, 2027," which means that it won't be retired before that day, one year after the release. The wording names only the earliest point at which retirement could happen, so don't record November 9, 2027 in your plans as a confirmed end date for Claude Fable 5.2.